**Troubleshooting: a library rejects the Sign in with Claude ID token**

*Applies to:* Sign in with Claude (beta), with any library or identity service that verifies ID tokens.

*Symptom:* The library or service refuses the ID token that Anthropic issued.

*Diagnosis:* Read `alg` in the token's header. That field names the algorithm that signed the token. Then find out which algorithm the library or service expects and compare the two. A difference between them is an algorithm error. For an app that has never been switched in the Claude Console, the header shows ES256, because that is the default Anthropic uses. Software that expects RS256 will not match it.

*Fix when the software can verify ES256:* Change what it expects. The location of the setting depends on the product.

- In `openid-client` v5, the client's metadata takes `id_token_signed_response_alg` with the value `ES256`.
- In NextAuth.js v4, the same key and value, `id_token_signed_response_alg` set to `ES256`, belong in the provider's `client` option.
- In Spring Security's OAuth 2.0 login, supply a resolver that returns ES256 as the expected algorithm. Spring's Advanced Configuration page for OAuth 2.0 login covers this.
- In WorkOS, open the OIDC connection's **Advanced settings** and choose ES256 for the WorkOS **ID token signing algorithm**.

For a product not listed here, look up the algorithm setting in that product's own docs.

*Fix when the software cannot verify ES256:* No local setting will help. Switch the app to RS256 in the Claude Console instead.